"What do I have to write so Claude can use my tide-table function?" asks a developer who is adding an assistant to a sailing club's website in Python.

On Claude Platform this work is called defining tools, and it has three elements: specifying the tool's schema, writing an effective description, and controlling when Claude calls the tool. For the sailing club, the schema states the inputs, such as a harbour name and a date. The description explains what the function returns. The third element governs when Claude calls it.

With the Anthropic Python SDK's tool runner, which is in beta on every model and runs tools when Claude calls them, the developer defines the tool with the `@beta_tool` decorator, type hints and a docstring. The async client uses `@beta_async_tool` on an `async def` function instead. Structured tide data, such as a JSON object, should be encoded as a string before the tool returns it.